**When tool decision attributes disappear**

Attributes can go missing from Claude Code's `claude_code.tool_decision` event when the OpenTelemetry SDK's attribute limit is smaller than the event's attribute count. The first to go is `parent_agent_id`, followed by `agent_id` and `request_id`, all three of which require v2.1.310 or later. After them come `permission_mode`, `classifier_category`, and `classifier_verdict`, an order that holds on v2.1.302 or later. Any of the six that an event lacks is skipped, and other attributes are dropped only after these. The setting that controls the limit is `OTEL_LOGRECORD_ATTRIBUTE_COUNT_LIMIT`.